A nightly housekeeping script at an online furniture shop archives old agent memory and deletes old conversations. One morning, the shop's long-running memory consolidation job has failed. That job is a dream, the research-preview Claude Managed Agents feature that reorganizes a memory store using past session transcripts, and the script removed something it was reading.

The developer had assumed an active dream locks its inputs. It does not. While a dream is `pending` or `running`, the 400 response guards only against archiving the dream itself. Archiving or deleting the input memory store mid-run makes the dream fail with `input_memory_store_unavailable`. Deleting one of its input sessions makes it fail with `input_session_unavailable`.

The housekeeping script should therefore skip any store or session listed in the `inputs` of a dream that is still `pending` or `running`.